Postman chose Claude for trust and fit as well as raw performance, according to Anthropic's case study on the API company. Anthropic's approach to information usage and organizational governance aligned with what Postman's customers expect. CEO Abhinav Asthana put it this way: "The fact that Claude is available through Amazon Bedrock and that Anthropic has a mature enterprise governance story matters a lot when we're talking to Fortune 500 teams."